# Troubleshooting: sampling settings or `budget_tokens` stop working

**What you see.** A request template from an older integration fails after it is pointed at Claude Sonnet 5, Claude Opus 4.7 or Claude Opus 4.8 on the Claude API. The template sets sampling parameters, which adjust how output tokens are chosen, or `budget_tokens`, a manual allowance for the model's thinking.

**Cause on Claude Opus 4.7 and Claude Opus 4.8.** Sampling parameters and `budget_tokens` are removed from both models, and adaptive thinking is the only thinking mode they support.

**Cause on Claude Sonnet 5.** Manual `budget_tokens` is removed, and non-default sampling parameters are rejected. The API version matters here. A request with this header has any sampling value rejected, including the default one:

```
anthropic-version: 2026-10-21
```

**Fix.**
1. Delete the sampling fields instead of resetting them to defaults.
2. Delete `budget_tokens`.
3. On Claude Sonnet 5, omit `thinking` to get adaptive thinking, which is on by default, and tune depth with `effort`: `low`, `medium`, `high`, `xhigh` or `max`.

**A related surprise.** Token counts may climb after a move from Claude Sonnet 4.6 to Claude Sonnet 5 even though the prompts are unchanged. The newer tokenizer counts about 30% more tokens for the same text.

**Confirm the target still fits the job.** Claude Sonnet 5 is an earlier Sonnet with near-Opus quality on coding and agentic work, 2576px high-resolution vision, a 1M context window and 128K max output. Claude Opus 4.7 is an older Opus with a 1M context window. It is highly autonomous and strong on long-horizon agentic work, knowledge work, vision and memory.